**Android events in the Zoom Meeting SDK React Native wrapper: nothing emitted from the bridge yet, correct?**

That matches what the Zoom plugin for Claude documents. Its native bridge notes, part of the Meeting SDK React Native reference, say that the Android bridge exposes lifecycle hooks but that its event emitter list is currently empty. The bridge is the native code between React Native and Zoom's Android SDK, and the emitter list is the set of events it declares. The hooks exist, while the list has no entries. The notes say "currently", so they describe the present state of the wrapper. What Android does return is a numeric result code from `joinMeeting` and `startMeeting`.